**I'm a member of the MCP Governance Working Group, but I can't open a pull request on the spec repo. How do I get my doc change in?**

Only members of the `modelcontextprotocol` GitHub organization can create pull requests on the Model Context Protocol (MCP) specification repository. Membership in the Governance Working Group is a separate thing, and WG Members may lack organization membership. In that case, draft your governance doc change in a fork or in a repository that the working group owns. Someone in the working group who does belong to the organization then opens the pull request for you and names you as the author.